**When the token budget runs low or a setting flips**

The remaining token budget falls under a threshold, or the user switches auto-approve on. The application detects such events, along with edits to files on disk and changes to the available tools, and wants the model to accept them as facts from the operator. In the Claude Messages API, a supported model such as Claude Sonnet 5.6 can be told at the point where the change happens, through an appended message with `role` `"system"`, known as a mid-conversation system message.